When agents need to build on findings that pile up over time, routing one-off events through a message bus is not the design Anthropic recommends. Its post "Multi-agent coordination patterns: Five approaches and when to use them" illustrates the situation with a research synthesis system. There, each agent keeps coming back to a common store, looks at the discoveries that other agents have written, and changes its own line of investigation in response. The pattern that fits this kind of work, according to the post, is shared state.